# Three Places to Try Skills: Claude Code, Claude.ai and the Claude API

Anthropic's anthropics/skills repository on GitHub holds skills for Claude, which are folders of instructions, scripts and resources for specialized tasks. Its README describes three places to try skills, and the setup differs in each.

| Where | How skills get there | Reference or entry point |
|---|---|---|
| Claude Code | The repository is registered as a Plugin marketplace, and a plugin is installed from it | `/plugin` commands |
| Claude.ai | The example skills are all already available to paid plans | "Using skills in Claude" support article |
| Claude API | Anthropic's pre-built skills can be used, and custom skills can be uploaded | Skills API Quickstart |

**Claude Code** involves explicit installation. One command registers the repository as a Claude Code Plugin marketplace:

```
/plugin marketplace add anthropics/skills
```

Either of its two plugins can be installed directly by name:

```
/plugin install document-skills@anthropic-agent-skills
/plugin install example-skills@anthropic-agent-skills
```

**Claude.ai** starts from a different position, because people on paid plans already have all of the repository's example skills available. The support article "Using skills in Claude" gives the instructions for using any skill from the repository and for uploading custom skills.

**The Claude API** serves developers who want skills programmatically. It supports both the skills that Anthropic has pre-built and custom skills that a developer uploads, and the Skills API Quickstart explains more.